**Q: I'm new to the Claude API. Can Claude actually run code on a file I upload, or does it only write code for me to run?**

It can run it. Add the code execution tool to your request and Claude gets a secure, sandboxed container where it runs Bash commands and creates, edits and manipulates files, including code it writes itself. That lets it analyze data, build visualizations, do complex calculations, run system commands and process uploaded files, all within the API conversation. A minimal request with the Python SDK:

```python
import anthropic

client = anthropic.Anthropic()

response = client.messages.create(
    model="claude-opus-5-6",
    max_tokens=4096,
    messages=[
        {
            "role": "user",
            "content": "Use the code execution tool to calculate the mean of [3, 5, 10]",
        }
    ],
    tools=[{"type": "code_execution_20250825", "name": "code_execution"}],
)
print(response.to_json())
```